**When Prove your domain is skipped at publishing**

**Prove your domain** is the publishing step in which the Claude Console asks for a DNS TXT record showing control of a Linked billing app's domain. Publishing skips it when domains that the organization proved earlier cover the homepage and every redirect URI that isn't local (local means `localhost`, `127.0.0.1`, or `[::1]`). In that case the redirect URIs are also free to be on domains other than the homepage's. Linked billing belongs to the Claude Platform OAuth beta.